Sasha maintains developer laptops and prefers typed commands to clicking through panels. She wants to see, refresh, and clean out the marketplaces that Claude Code installs plugins from.

Claude Code has commands for all three jobs. In the shell, with no session running, she uses:

```bash
claude plugin marketplace list
claude plugin marketplace update <name>
claude plugin marketplace remove <name>
```

Inside a Claude Code session, the equivalents are:

```text
/plugin marketplace list
/plugin marketplace update <name>
/plugin marketplace remove <name>
```

In both forms, `list` shows the marketplaces, `update` updates the named marketplace's listing, and `remove` removes it, with `<name>` replaced by the marketplace's name. Sasha should be careful with `remove`, because removing a marketplace can uninstall the plugins that were installed from it.